**Q: I came across something called the CloudBees Unify MCP Server on the Claude marketplace. What is it for?**

The CloudBees Unify MCP Server is a connector that links AI agents to CloudBees Unify, a DevSecOps platform for building, releasing, and securing software. Its Claude marketplace listing names four areas of coverage: feature flags, CI/CD, release orchestration, and security. The listing's own one-line summary reads: "Connect AI agents to CloudBees Unify: feature flags, CI/CD, release orchestration, and security." The page offers an "Add to Claude" option and lists the tools that the connector exposes to an agent, such as `automation_rerun` and `flag_configuration_get`.